The safety blocklist in Claude Managed Agents (beta) is a general list of hosts that sandbox code cannot reach even when a cloud environment uses `unrestricted` networking. Every other host on the internet is open in that mode. Because the blocklist is not an allowlist, it places no limit on which other sites the agent contacts and no limit on what the agent does once there. A developer who wants a list of permitted destinations uses `limited` networking with `allowed_hosts`.